October and November 2026 runs of Anthropic's internal defect-search benchmark on Claude Managed Agents did not always agree. Claude Sonnet 5.5 alone scored F1 0.783 to 0.788 in its three October runs, and all seven of its November runs came in lower, at 0.669 to 0.775. The cause is not known, and every run counts toward the reported mean of 0.760. Cost shifted as well: a Claude Fable 5.1 orchestrator with Claude Haiku 5.5 subagents cost $85.77 USD per run in October and $89.06 USD in November.